A contractor automating onboarding reports for a 2,500-person client has raised the page size to its maximum of 1000 and still sees only part of the client's Anthropic organization. She needs to know what to send to get the rest.

The Claude API's beta List Users endpoint, `GET /v1/organizations/users`, returns the needed markers in each response. `last_id` is the last ID in the `data` list and can be passed as `after_id` to fetch the next page. `first_id` is the first ID in `data` and can be passed as `before_id` to fetch the previous page.

```bash
curl "https://api.anthropic.com/v1/organizations/users?limit=1000&after_id=$LAST_ID" \
    -H 'anthropic-version: 2026-10-21' \
    -H "Authorization: Bearer $ANTHROPIC_API_KEY"
```

Here `$LAST_ID` holds the `last_id` from her prior response. She repeats the request while `has_more` is true. Either ID field can be null.